**Confirming that Anthropic accepted an MCP tunnel's connect token**

Once a Claude Enterprise MCP tunnel has been set up to send outbound connections through an HTTP forward proxy, the operator needs evidence that Anthropic accepted the tunnel's connect token. That evidence appears in the tunnel client's log, on Helm and on Docker Compose alike. Read the logs of the `tunnel-client` container or service and look for the text `relay authenticated`.